Mei is a nurse educator who would like to host Claude workshops in her city with Anthropic's support. She expects to move house next year and worries about being locked into a fixed term, or losing her chance for good if she has to pause.

Membership in Anthropic's Claude Community Ambassadors program, for people who lead local Claude communities, is ongoing as long as the Ambassador is hosting events and staying engaged. Those two conditions are what keep it going. Anthropic also allows for interruptions: if circumstances change, an Ambassador can step away and reapply when ready. For Mei, this means she could serve while she is running workshops, step away around the move, and submit a new application once she is settled and able to host again.